# Runbook: background sessions and the supervisor after a Claude Code update

This runbook is for a machine where Claude Code background sessions are running and the Claude Code binary has been updated. Background sessions are the conversations shown in agent view (`claude agents`, research preview), and the supervisor is the process that hosts them.

**Step 1: Inspect the supervisor.**

```bash
claude daemon status
```

The output gives the supervisor's state, version, socket directory and worker count.

**Step 2: Watch its log in a second terminal.**

```bash
claude daemon logs
```

This follows `~/.claude/daemon.log` and prints each new line as it arrives. It keeps going until you press `Ctrl+C`.

**Step 3: Move running sessions onto the updated binary.**

```bash
claude respawn --all
```

The `--all` form restarts running sessions.

**Step 4: Restart an individual session where needed.**

```bash
claude respawn <id>
```

With a short session ID, `respawn` restarts that session whether it is running or stopped, so this is the form to use for a stopped one. If the session has a saved conversation, it resumes from it.

**Step 5, optional: Replace the supervisor process.** To stop the supervisor without interrupting sessions, run:

```bash
claude daemon stop --any --keep-workers
```

The background sessions stay running, and the next supervisor reconnects to them. Leaving out `--keep-workers` stops the supervisor together with the background sessions it hosts, so decide which outcome you want before running the command. In either case, the next `claude agents` or `claude --bg` starts a fresh supervisor.